The 30-day limit on user profile changes applies to Claude Platform companies that offer zero data retention (ZDR) to their end customers. An end customer's user profile, whose ID goes on each request for that customer, shouldn't change at all. Where a change is needed, it can't happen more than once in any 30-day period. The new profile must be marked as ZDR-eligible first, and its ID is sent only afterward.